Google Cloud's Agent Platform needs two setup steps before the Cyber Verification Program can be used with Enterprise Frontier Safeguards (EFS, in beta) on Claude Models on Google Cloud (Google managed). Follow the setup guide from your Anthropic account team for both:

1. Set up your buckets.
2. Opt the project in to EFS.

Neither Google's enrollment steps nor your bucket setup performs step 2. The program must also be on for the project. A data retention exemption that covers the program makes the opt-in unnecessary.